# Questions and Answers: Reviewing a Cycle Through the Linear API

These answers rest on the linear-api skill reference in Anthropic's claude-tag-plugins repository, which documents the Linear GraphQL API.

**Who is making the request?**
`viewer` is the authenticated user. It offers `id`, `name`, `displayName`, `email`, `admin`, `isMe`, `teams`, `assignedIssues` and `createdIssues`, among other fields. That user's preferences and notification settings are in `userSettings`.

**How are other people and the workspace found?**
`users(filter, first, includeDisabled)` lists workspace members. `organization` represents the workspace itself, with fields including `urlKey`, `subscription`, `userCount`, `createdIssueCount`, `templates` and `integrations`.

**Which cycle is running now?**
A cycle is a numbered period with start and end dates, and `team { activeCycle }` returns the running one. There is no `currentCycle` field, and no `previousCycle` either; a team's cycles are listed by `team { cycles(filter, first) }`.

**What can a cycle report?**
Cycles are also reachable directly through `cycles(filter, first)` and `cycle(id)`. The key fields are:

```graphql
cycle {
  id number name startsAt endsAt completedAt progress
  scopeHistory completedScopeHistory issueCountHistory
  issues uncompletedIssuesUponClose
}
```

**Must the next cycle be created by hand?**
Usually not, because cycles are normally auto-created. When one is needed, `cycleCreate(input: {teamId, startsAt, endsAt, name})` makes it, and `teamId` must be the team's UUID.

**Can a cycle be changed afterwards?**
Yes. `cycleUpdate(id, input)` renames a cycle or edits its dates.